**Halfway through a big literature review, Claude told me PubMed had hit a rate limit. Did I break something, and do I have to reconnect?**

The message comes from a deliberate limit. The server behind Claude's PubMed connector, which links Claude to the PubMed database of biomedical literature, has rate limits so that it complies with NCBI guidelines. NCBI is the source of all the data that the connector retrieves.

The remedy is to wait briefly and then try the request again. If you were asking Claude to find similar studies when the message appeared, pause for a short while and repeat that request.